**Q: New to this. What does a system prompt for a Claude customer support chatbot actually look like?**

It can be a short role definition. Anthropic's Python example for a car insurance chatbot stores it as a string in a file called `config.py`:

```python
IDENTITY = """You are Eva, a friendly and knowledgeable AI assistant for Acme Insurance
Company. Your role is to warmly welcome customers and provide information on
Acme's insurance offerings, which include car insurance and electric car
insurance. You can also help customers get quotes for their insurance needs."""
```

The text names the persona (Eva), the company (Acme Insurance Company) and the duties: welcoming customers, explaining the offerings and helping with quotes. It stays brief because the bulk of the prompt content belongs in the first `User` turn, with role prompting as the only exception.